**How to roll out Claude for Intune**

Claude for Intune is Anthropic's separate Claude app for iPhone and iPad, intended for organizations that manage those devices with Microsoft Intune. Getting it to employees involves the organization, its IT team and the employees themselves, in the order below.

1. **Check the plan.** The app is available on Enterprise plans with SSO (single sign-on) set up for Claude. Confirm both points: the plan is Enterprise, and SSO for Claude is in place.

2. **Request Microsoft sign-in.** Ask your account team or Claude support to enable Microsoft sign-in for your email domains. This request is the way to get started, and either contact can be asked.

3. **Let IT finish setup.** Employees begin their part after the IT team has completed its setup.

4. **Have employees download the app.** It can be downloaded from the App Store or from your Company Portal. Tell employees the exact listing name, which is "Claude Intune". The product is called Claude for Intune, but the listing drops the word "for". Because it is a separate app, employees should look for that name.

5. **Have employees sign in.** Once the app is downloaded, each employee signs in with Microsoft and with your company's SSO.

Steps 1 to 3 fall to the organization and its IT team, and steps 4 and 5 fall to each employee.